`search-ads-analyst` is the one agent in Windsor.ai for Search Ads, a Claude marketplace plugin made by Windsor.ai. It is described as a search ads analyst for Windsor.ai and is meant for multi-step work across Google Ads, Microsoft Ads (Bing Ads) and Yahoo! JAPAN Ads. Examples include diagnosing a drop in conversions or a rise in CPA (cost per acquisition).